**Q: What happens in the estate brief when data doesn't come back, say the trust documents or an account's beneficiary? Does Claude fill in its best estimate?**

Guessing is ruled out. The estate-and-tax-brief skill in Anthropic's Claude for Financial Advisors plugin tells Claude never to fabricate what an estate plan says, whether a document is signed, what an account's actual titling or beneficiary is, what a prior year's return reported, or what happened in a prior meeting. Missing data is marked in this form:

```
— pending [connector/documents]
```

In the brief's comparison table, for example, an intended beneficiary the plan didn't supply reads "— pending estate documents", and an actual titling that no system returned reads "— pending [system]".